Seven models or fourteen: the number that can continue a conversation during a slow tool call on Microsoft Foundry comes down to who hosts it. Hosted on Azure, the options are Claude Haiku 5.5, Claude Sonnet 5, 5.5 and 5.6, and Claude Opus 4.8, 5 and 5.5. Hosted on Anthropic, the list grows to the Claude API's full 14, adding Claude Opus 5.6, Claude Fable 5.2, 5.1 and 5, and Claude Mythos 5.2, 5.1 and 5. Both counts refer to async tools on the Messages API.